**Design Note: Refusal Handling in a Claude Ticket Classifier's Evaluation**

A ticket classifier built on the Claude API with the Python SDK exists in two versions. The deployed one labels real tickets. The evaluation one, `classify_support_request(ticket_contents, actual_intent)`, also receives the correct label from a test case. This note records how the evaluation version treats a refusal, meaning a response whose `stop_reason` is `"refusal"` because Claude declined.

**Decision: score it as wrong and continue.** The deployed function raises an error on a refusal. Doing that during evaluation would let a single declined ticket halt the whole run. The evaluation version therefore returns an empty summary, an empty intent and `False` for correctness.

**Decision: capture usage first.** `message.usage` reports the input and output tokens a call consumed, and cost per classification is computed from it. Some refusals are billed, so leaving declined requests out would understate cost. The function reads usage ahead of the refusal branch and returns it on both paths.

```python
usage = message.usage
if message.stop_reason == "refusal":
    return "", "", False, usage

# parse summary and intent from the response text here

correct = actual_intent.strip() == intent.strip()
return summary, intent, correct, usage
```

**Decision: exact match after trimming.** On the normal path, a prediction is correct when the expected and predicted labels are equal once surrounding whitespace is stripped from both.

Both exits return four values in the same order, so the calling loop can unpack `summary, intent, correct, usage` without knowing whether Claude answered or declined.